**When my database tool throws, I just log it and send nothing to the Claude Managed Agents session. Good enough?**

Send a result anyway. The `run` step in Anthropic's TypeScript reference loop tries to report back on success and on failure, using `is_error` to mark the difference:

```typescript
let text: string;
let isError = false;
try {
  text = await callTool(call.name, call.input, signal);
} catch (error) {
  text = `Tool failed: ${error}`;
  isError = true;
}
await send({
  type: "user.custom_tool_result",
  custom_tool_use_id: call.id,
  content: [{ type: "text", text: text || "(no output)" }],
  is_error: isError
}, signal);
```

`callTool` is your own function and `send` is the loop's retrying wrapper around `sessions.events.send`. A thrown error becomes the text `Tool failed: ${error}` with `is_error` true, and empty output is replaced by `"(no output)"`.